**Cache misses in `system` on cloud providers and gateways, for Claude Code mods**

A Claude Code mod that caches content in the `system` field of `$.model.complete` can see misses when requests travel through an LLM gateway, Microsoft Foundry, Google Cloud's Agent Platform, Claude Platform on AWS, or Amazon Bedrock. On these routes the breakpoint belongs in `prompt`. The misses can occur when `prompt` begins differently between calls, because the system prompt opens with text fingerprinted from the beginning of the user message. Only `api.anthropic.com` removes that text before caching; the other endpoints keep it in the prompt. This text, added by Claude Code, is the attribution block.